**Decision guide: can my SDK put `cache_control` on a tool result?**

Anthropic's SDKs for the Claude API include a tool runner, currently in beta, that runs tools and returns their output to Claude in `tool_result` blocks. Editing a result before it is sent lets an application attach metadata such as `cache_control`, which enables prompt caching on the result, or reshape what the tool produced. Support depends on the language, so pick the approach from your SDK.

**Python: edit, then append.** Inside `for message in runner`, when `message.stop_reason == "tool_use"`, store the dict from `runner.generate_tool_call_response()` as `tool_response`. Set `block["cache_control"] = {"type": "ephemeral"}` on its `tool_result` blocks and finish with `runner.append_messages(message, tool_response)`. Supplying both messages stops the runner from auto-appending the original.

**TypeScript: edit in place.** When the stop reason is `"tool_use"`, await `runner.generateToolResponse()`, verify that `content` is not a string, and assign `block.cache_control = { type: "ephemeral" }` on each `tool_result` block. The runner appends the assistant message and the mutated response itself, so `pushMessages` is unnecessary.

**Go: use the inner block.** The outer `tool_result` block cannot be modified through the runner. The content blocks that a handler returns can carry `cache_control`, so set it there.

**C#: not currently supported.** The runner assembles the `tool_result` block on its own and has no hook for altering it before it is appended.

**Rust: no runner.** The Rust SDK does not include a tool runner. Applications write the manual loop, handling tool calls, tool results and conversation management in their own code.